`--profile`, in the latest version of the Claude Platform `ant` CLI, makes API requests ignore `ANTHROPIC_API_KEY` and `ANTHROPIC_AUTH_TOKEN`. Those requests also drop any `Authorization` or `X-Api-Key` line found in `ANTHROPIC_CUSTOM_HEADERS`. These rules hold unless you pipe a key or token to the command. The flag therefore lets you use a profile, meaning a stored sign-in, while either credential variable is set.

```bash
ant --profile other-ws models list
```